Olga entered the code on Microsoft's page, returned to Claude Code, pressed Enter at the confirmation, and found herself still signed out. She has tried twice with the same result.

This is the confirmation step of in-app Entra ID sign-in in Claude Code, shown when **Entra ID sign-in flow** is `device-code` or empty. **No, cancel** is preselected, so Enter alone cancels, and Claude Code saves nothing before the developer confirms. Olga should select **Yes, continue**, but only if the account shown is her own. Where Claude Code shows no account, she continues only if she entered the code herself. In any other case, **No, cancel** is the right choice.

VS Code users sign in with `claude auth login --organization-gateway` in a terminal. There, typing `y` and pressing Enter continues, and pressing Enter alone cancels.